Customers of an e-book converter report chapters that end mid-sentence. No exception was logged, and the saved arguments looked like ordinary, well-formed data. The converter has Claude Opus 5.6 pass each chapter to a saving tool, streamed through the Claude API's Python SDK with `"eager_input_streaming": True`, which sends tool inputs as they are generated.

The evidence is in `stop_reason`. If a streamed response containing `tool_use` blocks ends with `"max_tokens"`, the output limit cut the tool input short. The Python SDK's tolerant parser still turns the truncated input into a valid partial object, so parsing gives no warning. The loop has to check explicitly and refuse to run the tool:

```python
response = stream.get_final_message()
tool_uses = [b for b in response.content if b.type == "tool_use"]

if tool_uses and response.stop_reason == "max_tokens":
    raise RuntimeError("tool input truncated; retry with a higher max_tokens")
```

The fix for the chapter itself is a retry with a higher `max_tokens`.